Hoping to move ahead of other traffic, a solo developer of a wedding speech writer added `service_tier="auto"` to every Messages API call. Nothing changed, and the responses never reported the priority tier.

The parameter cannot grant priority by itself. Priority Tier, the service tier that the Claude API prioritizes over all other requests, works through the Messages API only for organizations that hold a Priority Tier commitment. The value `"auto"` is already the default: it uses Priority Tier capacity if available and other capacity if not. This developer has no commitment, so the calls run at standard tier.

Signing up is not possible either. Anthropic no longer sells commitments, and service tiers are legacy. Existing holders keep access until their contract end date, while anyone who needs guaranteed capacity should contact Anthropic sales.